A personal key or service account key that's scoped to the organization is the fallback for tools limited to API keys when they need the sensitive Claude Admin API actions a Console Admin API key can never perform. Those actions are setting a workspace's External Storage or human review, changing OpenTelemetry destinations or their workspaces, and sending `data_controls` requests. An access token remains the first choice. Any API key performs sensitive actions only while **Allow API keys to perform sensitive actions** is on in the Claude Console.